A wedding florist receives an inquiry from someone who has never written before. A friendly opener that implies they are old acquaintances would be embarrassing, and the florist wants to be sure a drafted reply will not assume a history that does not exist.

The inbox-manager skill in Anthropic's Small Business plugin tells Claude never to invent context, and this is one of the rules that apply to every reply draft. The skill's reply-drafting reference gives two examples. Claude does not write "great to hear from you again" if there is no prior thread, and it does not write "hope the install went well" if nothing says it did.

For the florist's inquiry, the first example fits directly. With no earlier exchange on record, the draft, which goes out under the florist's name, makes no reference to a past conversation.